**Deciding whether to take AI Fluency for Scientists (beta)**

AI Fluency for Scientists is a Claude Academy course, currently in beta. It is a structured program that teaches scientists to approach their work in an AI-fluent way. Four questions help decide whether it fits.

**Is your work in the life sciences?** The course is aimed at working life scientists. Bench, computational and clinical researchers are all in scope.

**Have you used AI before?** The answer does not matter for this course, because no AI experience is needed.

**Do the time and the credential suit you?** Plan for 3 hours spread over 40 lessons. The course awards no completion badge, so someone who needs a badge as proof of training will not get one here.

**Do you need what it teaches?** Take the course if any of these three abilities is missing from your practice:

- getting help with the analysis of sensitive data without sharing that data
- asking for answers you can check, with code, assumptions and sources laid out
- handing off an entire workflow and then testing whether its result deserves your trust

The course also leaves you with three things you have built yourself. The first is a workspace in which Claude already knows your research, which suits anyone tired of re-explaining a project. The second is an agent that finds new papers in your field and reports to you weekly. The third is a benchmark of five tasks that shows whether a new model is better at your work.

A computational biologist who has never opened Claude and wants a weekly report on new papers is a good match. A researcher whose main goal is a badge is not.